Method calls come only after a readiness signal in the sequence that the Zoom plugin for Claude gives for Contact Center web campaigns. An integration begins by loading the script with its API key, then waits until `zoomCampaignSdk:ready` arrives. From that point it calls methods, and the final step is managing SDK event subscriptions, both subscribing and unsubscribing. The plugin's "Web Lifecycle and Event Model" reference calls this the Web Campaign SDK Runtime.